**`Marketplace "<name>" is registered from an untrusted source`**

Claude Code prints this line when you run the following in your shell:

```shell
claude plugin marketplace update <name>
```

It means the marketplace, a catalog Claude Code installs plugins from, carries a name reserved for official Anthropic marketplaces, while the source it was registered from isn't an `anthropics` GitHub repository. `claude-community` is one such reserved name. The full message states the rule: `Only repositories from 'github.com/anthropics/' can use this name.`